Routing only part of your traffic through the safeguards means putting that traffic in its own workspace, because coverage spans all models and all requests within a workspace. It can't be the Default Workspace. With a Legacy Zero Data Retention (ZDR) arrangement it should be newly created, as the Claude Console doesn't let existing **Legacy ZDR** workspaces pick the option. During creation on Claude Models on Google Cloud (Anthropic managed), select the card for the beta feature, labeled **Enterprise Frontier Safeguards**.